A grant-writing tool has a "jump to evidence" button that works across PDF guidelines, plain text notes and structured lists. With one shared handler for all three, the button sometimes lands one position off.

In the Claude API's citations feature, a citation's location format depends on the type of document cited:

| Document type | Location | Indexing |
|---|---|---|
| PDF | Page number range | 1-indexed |
| Plain text | Character index range | 0-indexed |
| Custom content | Content block index range | 0-indexed |

A custom content document is one made of content blocks the developer supplies, and its range refers to that original content list. End positions are exclusive in all three formats. The button needs a branch per type: open the PDF counting pages from 1, slice the notes counting characters from 0, and select list items counting blocks from 0.